A local MCP server in Claude Desktop on 3P can crash because its token expired and then come back up holding that same expired token. This happens when the cached output of its `envHelper` script is allowed to outlive the token. The cache's maximum age, checked at server start and restart, is 300 seconds by default and is controlled by the integer `envHelperTtlSec` on the server's `stdio` entry in `managedMcpServers`. Keeping it no higher than the token's lifetime avoids the problem, as here for a token that lasts 60 seconds:

```json
"envHelperTtlSec": 60
```